A wealth advisor with six client meetings on her calendar each week spends her evenings pulling together notes so she doesn't walk in cold. She asks her firm's platform team whether something could assemble that material for her ahead of time.

The Meeting Prep Agent (`meeting-prep-agent`) in Anthropic's GitHub repository anthropics/financial-services is built for this: it produces a briefing pack before every client meeting. It comes in two forms. An analyst or advisor can install it as the `meeting-prep-agent` Cowork plugin, and a platform team can deploy it as a Claude Managed Agent from the directory `managed-agent-cookbooks/meeting-prep-agent`, which is the cookbook for `POST /v1/agents`. Both forms have the same source, so her team can choose whichever surface fits how the firm works and get the same agent.